# Planning memo: monthly spend and throughput for a summarization service

**Workload.** The service runs on Claude Fable 5.1 and uses, each month, 30 million uncached input tokens, 5 million output tokens and 200 million tokens of prompt cache reads. This memo compares those three items with Claude Fable 5.2 (`claude-fable-5-2`).

| Item | Claude Fable 5.1 | Claude Fable 5.2 |
|---|---|---|
| Input, 30M | $10 × 30 = $300 | $8 × 30 = $240 |
| Output, 5M | $50 × 5 = $250 | $40 × 5 = $200 |
| Cache reads, 200M | $0.25 × 200 = $50 | $0.20 × 200 = $40 |
| Total | $600 | $480 |

Prices are in USD per million tokens, and the comparison assumes the same token counts on both models. Claude Mythos 5.1 is priced like the first column and Claude Mythos 5.2 like the second.

**Request size.** Both 5.2 models have a 1M token context window by default and can return up to 128k output tokens per request.

**Rate limits.** Claude Fable 5.2 has a rate limit to itself. Requests moved to it stop drawing on the combined limit of Claude Fable 5.1 and Claude Fable 5. A Mythos upgrade works differently, because Claude Mythos 5.2 stays in one combined limit with Claude Mythos 5.1 and Claude Mythos 5.

**Platform options.** Besides the Claude API, Claude Fable 5.2 is offered on Microsoft Foundry, on Amazon Bedrock (`bedrock-runtime`), on Claude Platform on AWS, and on Claude Models on Google Cloud in both its Anthropic managed and Google managed forms.